**Q: I've hooked up the TypeScript MCP server from claude-quickstarts. When I ask for a repo edit in Claude Desktop, Desktop is the one running the code, right?**

No. In the `managed-agents/mcp-server-typescript` quickstart from Anthropic's claude-quickstarts repository, Claude Desktop is the frontend and Claude Managed Agents is the backend. The Claude you type to in Desktop plays the part of a relay. It calls the MCP tool `send_message` with your words, then calls `wait_for_idle`, which blocks until the managed agent finishes its turn, and finally shows you the reply. Tool use, code execution and repo edits all happen inside the Managed Agents session. Desktop carries messages in and replies out.